**Old output, commentary, new code and tool calls together**

The output of a finished script, a sentence from Claude, a new script and the calls that script makes can all arrive in the same Claude API message. `claude-sonnet-4-6` returned such a message in the Claude Cookbook's Python expense example from November 2025. It opened with a Code Execution Result listing three employees above the $5,000 standard budget, continued with text announcing a check for custom budget exceptions, then gave a Server Tool Use block with the code and three Tool Use blocks that the code called, six blocks in total. Mixed messages like this can occur with Programmatic Tool Calling (PTC).